The agent-initiated message header is included in emails that Claude sends through the write tools of the Microsoft 365 connector, the admin-enabled tools that let Claude take actions in a work or school account. The header identifies the email as agent-initiated. Other write actions have no such marker at present: Teams messages, file writes, and calendar writes aren't currently tagged.